**`/phone/metrics/emergency_services/` in the Zoom Phone Dashboard API**

The prefix `/phone/metrics/emergency_services/` holds six GET endpoints in the Dashboard group of the Zoom Phone API. Five end in `users` and one ends in `devices`. The `devices` endpoint, `listPhoneRealtimelocation`, lists real-time location for IP phones, and its counterpart `listUserRealtimeLocation` does the same for users. The Zoom plugin's Phone reference in Anthropic's knowledge-work-plugins repository lists these paths:

```
GET /phone/metrics/emergency_services/default_emergency_address/users
GET /phone/metrics/emergency_services/detectable_personal_location/users
GET /phone/metrics/emergency_services/location_sharing_permission/users
GET /phone/metrics/emergency_services/nomadic_emergency_services/users
GET /phone/metrics/emergency_services/realtime_location/devices
GET /phone/metrics/emergency_services/realtime_location/users
```